How much detail should a design prompt hold? A developer making a product page for a headphone maker has written two lines and keeps getting cream and serif from Claude Opus 4.8.

Anthropic's example spec, a desktop landing page for a supplement brand called AEFRM, shows the level that works. It sets a mood first and bounds the palette last:

```text
The visual direction should come from a cold monochrome atmosphere using pale silver-gray tones that gradually deepen into blue-gray and near-black, similar to a misted metallic surface.

Use this tonal system across the full page instead of introducing bright accent colors.

Color palette should stay within this range:
#E9ECEC, #C9D2D4, #8C9A9E, #44545B, #11171B.
```

Between those parts, the spec requests clear horizontal sections, a centered max-width container, generous margins, and a square, angular sans-serif with wider letter spacing than usual. Claude Opus 4.8 follows explicit specs precisely, so the headphone page needs its own choices for the same items.